Absence from Anthropic's published coverage list is no proof that a beta or research preview feature on Claude Platform is encrypted with the customer's key, because such a feature might not be covered. Nor does the published set of turned-off and changed features claim to be complete. A team review of that set should therefore come first, ahead of setting up customer-managed encryption keys (CMEK).